Which endpoint produced this record, with what query parameters, and in which run? An archive built from Anthropic's Compliance API can answer those questions if it stores the source endpoint, the query parameters, and the run timestamp with the exported data, and adds a content hash of every individual record. Kept for chain of custody, this set of values is known as provenance metadata.